A required field in a schema for structured outputs or strict tool use causes trouble when the input text has no value for it. Claude Opus 5.6 can then make up a value or fail to match the schema, and retrying might not help. The remedy is in the schema: make the field optional, or allow `null`. When the prompt tells the model to return `null`, the schema must permit `null` as well.